An executive assistant, Grace, wants Claude Desktop to pull together a briefing from her own inbox, a shared team mailbox, a slide deck in SharePoint, and a Teams chat. She asks whether IT must enable something extra first.

If her company's local Microsoft 365 connector uses the standard read scopes, these sources are covered. `User.Read` reads her profile. `Mail.Read` and `Mail.Read.Shared` cover her mailbox and shared ones. `Calendars.Read` and `Calendars.Read.Shared` read events in her own and shared calendars and find meeting times. `Files.Read.All` reads OneDrive and SharePoint files, `Sites.Read.All` reads SharePoint site content, and `Chat.Read` reads Teams chat messages, in each case those that she can access. `OnlineMeetings.Read` reads her online meetings. The remaining scope, `offline_access`, refreshes tokens without prompting her again.